**Background: how SEP-1302 organized MCP's community groups**

The Model Context Protocol (MCP) community records proposals in numbered documents called SEPs. SEP-1302, titled "Formalize Working Groups and Interest Groups in MCP Governance", is a Standards Track SEP that tadasant created on 2025-08-05, with no sponsor. Its status is Final, and it is preserved as a historical record of the design as accepted. Later changes do not appear in it, so the current specification and its changelog are the authority on requirements.

Before the proposal, contributors had organized themselves into separate systems. The Steering group had long run a handful of collaborative groups through Discord channels such as security, auth and agents. In parallel, the "CWG Discord" had a semi-formal process for grassroots initiatives such as hosting, UI, tool-interfaces and search-tools, mostly aimed at producing artifacts for SEP consideration.

An earlier proposal, SEP-994, introduced the terms "Working Group" and "Interest Group" for MCP sub-communities and resulted in the merging of the Discord communities. That left three needs: one unified approach for the existing initiatives, a standard process for creating and retiring groups, and a clear line between the two group types. SEP-1302 answered by formally defining both terms, including what each group is meant to achieve and how it is created, governed and retired.

The line it drew separates problems from solutions. An Interest Group (IG) facilitates discussion in order to define problems that MCP should solve. A Working Group (WG) advances a specific solution by collaboratively producing deliverables, which are either SEPs or community-owned implementations of the specification.